**Hi! I'm pretty new to plugins and I noticed the Spanner one in the Claude Marketplace says "Verified." I took that to mean Anthropic confirmed who made it. Did I read that correctly?**

You did. In the Claude Marketplace, the Spanner plugin's developer tier is Verified, and the marketplace defines the term this way: "Verified plugins come from developers whose identity Anthropic has verified." The label is therefore a statement about the developer: Anthropic has checked who they are. It appears on the listing for the Spanner plugin, the Databases-category plugin for working with Spanner data through natural language.